A scientist deciding what to hold constant in a research project ends up with a two-page write-up: one page on where the project stands, with a diagnostic summary and Goldilocks test results showing whether it is over- or under-constrained, and one page on strategy and contingencies. This is the Parameter Strategy Document, the output of Skill 4, Parameter Fixation Strategy, within scientific-problem-selection in Anthropic's bio-research plugin (GitHub repository anthropics/knowledge-work-plugins).